**Before I write a wrapper that forwards my Claude message payloads to the token counter: what has to be stripped or handled separately?**

Claude's token counting endpoint takes the same structured input used to create a message, including system prompts, tools, images and PDFs. Three kinds of input that the Messages API accepts make it return `invalid_request_error`:

- Server tools such as web search, web fetch, code execution and tool search. The advisor tool is the one server tool that is allowed.
- The MCP connector.
- `image` or `document` blocks whose source is `url` or `file`.

Convert images and PDFs to base64 to count them. For requests with server tools or MCP servers, read token consumption from the `usage` object in the Messages API response.